An agent status of `paused` has a narrow meaning on a self-hosted Claude Managed Agents server. It covers what the server has on record about that agent's own sessions and nothing beyond that. Some work can carry on despite the status, so treat it as incomplete evidence. Once the agent reports `paused`, look at which containers or pods are still running to see what actually remains active.